The "Model deprecations" page of the Claude Platform documentation gives the lifecycle status and the retirement commitments for every Claude model. It is found at https://platform.claude.com/docs/en/about-claude/model-deprecations. Claude Opus 4.8 shows what those two kinds of information look like: its status is Active (legacy), and its retirement is set for not sooner than May 28, 2027.